Marta runs a small tutoring site on a shared host where the only server setting she can edit is the `.htaccess` file. Her embedded Zoom classes look blurry, and she wants HD video. The SharedArrayBuffer guide in the partner-built Zoom plugin, in the anthropics/knowledge-work-plugins repository, covers her case. The Zoom Meeting SDK Web needs SharedArrayBuffer, a shared-memory browser API, to send 720p video, and SharedArrayBuffer requires cross-origin isolation, which the server enables through HTTP headers. On Apache, the guide sets both headers in `.htaccess`, wrapped in an `IfModule` block for `mod_headers.c`:

```apache
<IfModule mod_headers.c>
    Header set Cross-Origin-Opener-Policy "same-origin"
    Header set Cross-Origin-Embedder-Policy "require-corp"
</IfModule>
```

The first line sets the opener policy to `same-origin`, and the second sets the embedder policy to `require-corp`.